Someone who already runs an agent harness, whether Claude Code or any other MCP-compatible agent, can keep it and add production session context from a separate product. Signup for that product is self-serve, the install is code-first, and pricing is usage-based, with a free tier that its Claude marketplace listing describes as generous. The product is Subtext, which the listing presents as the session context the harness was missing.